Greater speed, better work and a lower running cost are the reasons Anthropic's case study gives for a model change at Firecrawl. The company had been running Claude Tag, Anthropic's agent for team channels, on Claude Opus 5. Within two days of the newer model's release in September, Firecrawl moved it to Claude Opus 5.5, with its 1M-token context window.